**How do I point a Python agent at GitHub's MCP server? Do I pip install something?**

In the Claude Cookbook notebook "The observability agent" (published September 12, 2025), the official GitHub MCP server runs as a Docker container, so Docker must be running on your machine. MCP (Model Context Protocol) is an open-source standard for connecting agents to external systems. For the Claude Agent SDK in Python, you describe the server as a dict holding the launch command, its arguments and its environment:

```python
import os

github_mcp = {
    "github": {
        "command": "docker",
        "args": [
            "run", "-i", "--rm",
            "-e", "GITHUB_PERSONAL_ACCESS_TOKEN",
            "ghcr.io/github/github-mcp-server",
        ],
        "env": {"GITHUB_PERSONAL_ACCESS_TOKEN": os.environ.get("GITHUB_TOKEN")},
    }
}
```

Pass the dict to `ClaudeAgentOptions` as `mcp_servers=github_mcp`. You also need a GitHub Personal Access Token available as `GITHUB_TOKEN`.